**The delete operation of the Plugins API**

The delete operation of the Claude Enterprise Plugins API is `DELETE /v1/organizations/plugins/{plugin_id}`, and it needs an Enterprise Admin API key with the `write:plugins` scope. Its result equals an administrator deleting the plugin in claude.ai. By the time the response arrives, no read returns the plugin, any of its versions or any of their files, and members have stopped being served it. The operation acts on the whole plugin at once, because the API cannot delete a single version. Nothing brings a deleted plugin back.